A site reliability engineer named Adaeze already streams event data from her company's Claude cloud sessions into a monitoring tool. The company, on an Enterprise plan, is about to enable Chat and Cowork unified, and she wonders whether her feed will go quiet once work starts from ordinary chats.

It won't. In the new unified Claude experience, a conversation starts as a chat and moves into a cloud session, an isolated sandbox managed by Anthropic, when a task needs to run code or work with files. If the organization has set up OpenTelemetry (OTEL) export in Organization settings, that cloud session sends the same events as other cloud sessions. By default, those events contain metadata only.

Before Adaeze builds more on this feed, she should know that Anthropic recommends using the Compliance API, which covers unified conversations with the organization's existing access keys.